**Claude Code refuses commands after a sandbox failure**

In a Claude Code session where Bash sandboxing is mandatory, such as one with `sandbox.failIfUnavailable` turned on, a sandbox failure causes Claude's shell commands to be refused. The refusal names its cause, following either `but failed to initialize:` or `stopped being available in this session:`. Deal with that cause and start Claude Code again. You can recognize these refusals by the words `Sandbox is required`.